Choosing **Custom OIDC** in the Claude Console begins the Anthropic setup for an Okta workload under Workload Identity Federation (WIF). The option is reached from the Workload identity page, `platform.claude.com/keys/workload-identity`, after a click on **Connect workload**. A wizard follows and covers three tasks: registering the issuer, creating a service account and creating a federation rule. The wizard creates these resources itself from the values that the user supplies.